The scheduled deployment limit in Claude Managed Agents is 1000 per organization. Scheduled deployments are the beta feature (header `managed-agents-2026-04-01`) that fires an agent on a recurring cron schedule and creates a session autonomously at each firing. The maximum applies to the organization as a whole. An organization that needs more than 1000 of them can contact Anthropic support.